# Checklist before changing the configuration of a Linked billing app

Edits on your side can break token refreshes for customers who did nothing. Run through this list before you change an app that uses per-customer OAuth tokens in Linked billing, a feature of the Claude Platform OAuth Beta Service.

**Are you changing or archiving the operator service account?** Every refresh of a working customer token then gets `unauthorized_client`. This case is the exception among `4xx` errors: sending the refresh again can't help.

**Are you removing `offline_access` or the default workspace?** Expect `unauthorized_client`, with the cause usually named in `error_description`. Nothing is revoked, so restore the setting and send the refresh again.

**Are you removing `billing:attribution`, or adding a `scope` parameter to the refresh request?** Either one produces `invalid_scope`. No token is revoked, and the refresh can be resent after the fix.

**Are you touching client authentication?** A failed client assertion, the JWT that identifies your app to `auth.claude.com`, returns `invalid_client`. Other request mistakes return a `4xx` such as `invalid_request`. Correct them and resend.

**Are you archiving a workspace?** Watch for `invalid_grant`. The response gives no reason, so look at the pattern. When all customers get it at the same moment, search for a cause on your side, and an archived workspace is one. Also check whether the customer's organization is suspended. Only after both checks should you conclude that the token expired or was used, the connection ended or its workspace was archived, and link the customer again. Stop refreshing the affected customer in the meantime.

**Does the change assume that every customer has an access token?** Customers who approved only the deprecated scope have none of their own, so a design that passes each customer's token to a sandbox doesn't cover them.